Modernization outcomes in weeks rather than years, with critical business logic preserved and risk reduced, are what Anthropic and Deloitte say enterprises are achieving. The means they name are Claude Code and tested AI-driven frameworks for the software development life cycle. This claim appears in the description of the two companies' on-demand webinar, "Transform Legacy Systems into Strategic Assets: Code Modernization with AI."